A production planner has ten minutes before the morning meeting and needs to know which defect case is most pressing and whether anyone is responsible for it.

The open items table in the Quality Register, the live quality dashboard of the Claude for Manufacturing plugin, is sorted for that question. Rows with a customer-escape clock come first, with the soonest deadline at the top. The remaining rows follow by age. The columns are NCR (the nonconformance report number), part, lot, status, 8D step (the stage of the problem-solving report), owner, due, escape clock and age in days. NCR, part and lot numbers are set in mono type. When nobody has assigned an owner, the cell reads *unassigned* and is never left blank, so the planner can read down the owner column and pick out the cases that no one holds.